Changing only the `state` or `enabled_events` of a webhook endpoint is enough to encrypt its `name` and `description` with your key, because any update does so. The signing secret follows a separate rule: creating the endpoint or replacing the secret is what encrypts it. Creation also encrypts the two text fields. These rules describe organization webhooks, in beta on the Claude API under `/v1/organizations/webhooks`, and they hold when the organization's default workspace uses a customer-managed encryption key.